**Effort on Claude Fable 5.1**

Effort is the primary control on Claude Fable 5.1 for trading off intelligence, latency and cost. It has five levels: `low`, `medium`, `high`, `xhigh` and `max`. The default is `high`, which is also the recommended starting point. From there, test the remaining four levels against your own evals, the test tasks that measure quality for your application, to find the level that suits the workload.